**A dead page after clicking to sign in to a tunneled connector**

If the OAuth redirect for a Claude Enterprise MCP tunnel connector points at a tunnel address and the page won't load, the browser needs a different destination. Provide a sign-in URL that members can reach from their browsers. Start by choosing the method that Claude uses to find the OAuth endpoints, and put that method into effect. Where you rely on a Tunnel OAuth configuration, enter the reachable URL as the **Authorization endpoint**.